**What related-skills-surfacer does not do**

The related-skills-surfacer skill, which suggests community legal skills within the legal-builder-hub plugin of Anthropic's claude-for-legal repository, states three things it does not do. It does not install anything. It does not interrupt a task in progress, because surfacing happens at the end of a task and not in the middle. And it does not nag, a limit it spells out as "One mention per skill, ever."